**`EnterPlanMode` output in the Claude Agent SDK for TypeScript**

`EnterPlanMode` is a tool in the TypeScript Agent SDK (`@anthropic-ai/claude-agent-sdk`) whose result confirms that plan mode was entered. The output type, `EnterPlanModeOutput`, consists of a single required field, the string `message`. There are no optional fields on it, and it has no plan field or status flag.

```typescript
type EnterPlanModeOutput = {
  message: string;
};
```